# `indication` compared with `registry.indications` in the Clinical Trial Forecast skill

The project.json that Claude writes under the `forecast_scope.md` prompt of the Clinical Trial Forecast skill (anthropics/life-sciences) must match the project schema exactly. Its top-level fields are `title`, `scope_label`, `public_thesis`, `focal_trial`, `indication`, `target`, `asset`, `report`, `simulation`, `registry` and `notes`. Indications appear in two of them, in different shapes.

| | `indication` | `registry.indications` |
|---|---|---|
| Position | Top-level field | Inside `registry`, the searches that build the evidence base |
| How many | One | The trial's indication first, then up to 2 others |
| Identification | `name`, `aliases` | `id` (snake_case), `name`, `aliases` |
| Population | `reference_population`, the population the trial enrolls | `reference_population` |
| Endpoint | Nested `key_endpoint` | `key_endpoint_description`, `key_endpoint_keywords` |
| Search query | None listed | `ctgov_condition_query` |
| Justification | None listed | `why` |

The nested `key_endpoint` has four parts. Alongside its `label`, the `description` names the efficacy measure on which this trial and its precedents are judged. The `keywords` are 5-10 words or phrases that find the endpoint in registry outcome text, and `typical_timepoint_weeks` is a number or null.

Extra entries in `registry.indications` are allowed only when they hold precedent trials the forecast needs. A neighbouring indication where the same class ran phase 2 and phase 3 is the prompt's example. Each `ctgov_condition_query` is a ClinicalTrials.gov condition query, kept specific enough that a pull stays in the hundreds.

One rule covers both fields. Like every field except `notes`, they reach the steps that search the web, so nothing that the person's background marks as confidential may appear in them. The same applies to `public_thesis`, which restates the request for web-enabled researchers who see neither `question.md` nor the background.